The user's prompt in a C# call to the Claude API is wrapped in its own object, a `UserMessageParam` whose `Content` property holds the text. The model is chosen with a constant, `Model.ClaudeOpus5_6`, and the quickstart sets `MaxTokens` to 1000. These values come together in `MessageCreateParams`, which the Anthropic C# SDK sends when `client.Messages.Create` is awaited on a client made with `new AnthropicClient()`.

```csharp
using Anthropic;
using Anthropic.Models.Messages;

var client = new AnthropicClient();
var message = await client.Messages.Create(new MessageCreateParams
{
    Model = Model.ClaudeOpus5_6,
    MaxTokens = 1000,
    Messages = [new UserMessageParam { Content = "Describe a lunar eclipse." }],
});
```